A group-to-role mapping changes how roles work for a whole Claude for Government organization as soon as one exists. With no such mapping, members keep their roles unless a rule moves them to another organization. With at least one, every member linked to the directory gets the role mapped to their group, or **User** if none of their groups is mapped. A Primary Owner is the exception. Because **User** is the fallback, no group needs to be mapped to it.